**No turn-scoped messages here: how does the user still get updates?**

A team may build a Claude agent that runs long chains of tool calls and discover that turn-scoped system messages, the beta instructions that last until the next user message, aren't available to it. The reminder triggered by silent steps relies on those messages, so another route is needed. Anthropic's recommendation for that case is to tell Claude to provide regular updates and to place that instruction in the system prompt.